`"workflows": {"type": "enabled"}` keeps dynamic workflows on inside the `multiagent` block of a Claude Managed Agents (beta) agent. The basic setup, whose roster of delegates contains only `{"type": "self"}`, leaves them enabled. A workflow run handles work with many pieces, and the agent's `system` prompt should state when to begin one. A sample line reads: "When a request needs dozens of sources read, start a workflow run that reads them in parallel and combines the findings."